Progress updates let an application using async tools on the Messages API report on a slow custom tool call without ending it. Such an update is late, meaning that it comes after the call's first result, and running, meaning that it has `status: "running"`:

```json
{ "type": "tool_result", "tool_use_id": "toolu_01", "content": "Job 12 is halfway through the tests.", "status": "running" }
```

The call remains open afterward, and its final result still has to be sent. This works on Claude Opus 4.8 and newer models, and older ones return a 400 error.